QuickStart's record tools make up the largest group among the 24 tools that this accounting plugin lists for Claude. The Claude marketplace listing shows these ten names:

- `create_record`
- `read_record`
- `update_record`
- `delete_record`
- `list_records`
- `read_record_sublist`
- `get_record_model`
- `get_record_apply_candidates`
- `execute_record_action`
- `execute_record_transform`

Each name contains the word "record" or "records", preceded by a verb such as create, read, get or execute.